**Q: What does it mean when a harmless refactoring request to Claude Fable 5.1 ends with `stop_reason: "refusal"`? Did I break a rule?**

Not necessarily. Claude Fable 5.1 runs safety classifiers, and when one of them blocks a request, the Claude API response carries `stop_reason: "refusal"`. The classifiers sometimes block benign coding work by mistake, which is called a false positive. Claude Fable 5.1's classifiers make this mistake less often than Claude Fable 5's did at launch, but the mistake still occurs, so expect it occasionally. If your request happened to involve hunting for vulnerabilities in source code, that activity is permitted on Claude Fable 5.1. Three known triggers are worth checking: asking whether code compiles, using a lesser-known programming language without context, and tools that return base64-encoded data.